**My agent used to hang for half a minute on dead URLs. Now it bails much sooner. Did something change in Claude Code?**

Yes. Claude Code 2.1.359, released January 5, 2027, shortened how long WebFetch, the tool Claude uses to fetch web pages, waits when a site doesn't accept a connection. The limit became 10 seconds, where it could previously run up to 30.

If 10 seconds doesn't suit you, set the `CLAUDE_CODE_WEBFETCH_SILENCE_MS` environment variable. When it's set, it replaces the 10-second limit. To check whether your install includes the change, run:

```
claude --version
```

The 10-second figure applies specifically to the case where a site won't accept the connection.